Anthropic's Claude brand consolidation was a change of names and web addresses, announced on September 16, 2025. It unified the company's developer offerings under the Claude brand, so developers saw updated naming and URLs across the platform and its documentation. The developer interfaces were outside its scope: API endpoints, headers, environment variables, and SDKs all stayed the same, and existing integrations continued working without any changes.